With twenty minutes before a meeting, a product counsel needs to see which lines in an ad must go and which can stay. The marketing-claims-review skill in Anthropic's claude-for-legal product-legal plugin has Claude fill in the same block for every claim:

```markdown
**Claim:** "[exact quote]"
**Type:** [Specific factual | Comparative | Implied | Absolute]
**Substantiation on file:** [Yes — link | No | Unknown]
**Call:** [✅ Fine | ⚠️ Needs substantiation | ⚠️ Needs rewording | 🔴 Cut]
**Suggested fix:** "[alternative phrasing that keeps the energy]"
**Why:** [one line]
```

Substantiation here means evidence supporting the claim. In the finished review the blocks are grouped by call: 🔴 first, then ⚠️, then ✅. The lines marked for cutting therefore sit at the top of the claim-by-claim list, where she will read them first.